`scopeId` (Java), `scopeID` (PHP), `ScopeID` (C# and Go) and `scope_id` (Python) all name one filter on `GET /v1/files`. Its value is the ID of a Claude Managed Agents (beta) session, for example `sesn_abc123`, and it limits the Files API list to files associated with that session. The filter requires the `managed-agents-2026-04-01` beta header. Every file in the result carries an `id` and a `filename`.

```python
files = client.beta.files.list(
    scope_id="sesn_abc123",
    betas=["managed-agents-2026-04-01"],
)
```